**A PHP service on `bedrock-runtime`**

Picture a PHP service that reaches Claude on Amazon Bedrock by way of `bedrock-runtime`, meaning its calls go to the `InvokeModel` API. Of the two Bedrock classes in the Anthropic PHP SDK, the one for this service has the plain name `Anthropic\Bedrock\Client`. Two static methods can create it, `::withCredentials()` and `::fromEnvironment()`, the second of which appears here.

```php
$bedrock = \Anthropic\Bedrock\Client::fromEnvironment();
```